**How `/mnt` is built on a macOS worker host**

`/mnt`, on a Mac running a Claude Managed Agents self-hosted worker (beta), is a symbolic link rather than a real directory. It points to `/System/Volumes/Data/mnt` on the data volume, which is writable, and macOS creates it from a line in `/etc/synthetic.conf`. The `memory` directory itself is made at `/System/Volumes/Data/mnt/memory`, so the worker finds it as `/mnt/memory` when it mounts memory stores. Administrator rights are needed to set this up.